A delegation message, the text that a coordinator agent sends to a subagent, lands in the subagent's thread, and the `auto` tool permission in Claude Managed Agents (beta) counts nothing in that thread as the client's intent. The client itself posts no messages there, and the coordinator's wording is not a substitute for the client's. Excluding the message from intent does not make it invisible: the server can read text that is not intent, and such text can affect the outcome for a call, even toward allowing it.